**Memory tool on Microsoft Foundry: supported? Our other team is on Google Cloud.**

Both teams can use it. Microsoft Foundry supports the Claude memory tool, and so does Claude Models on Google Cloud in each of its two versions, Anthropic managed and Google managed. Your Google Cloud team therefore doesn't have to check which version it uses before adopting the tool. On all three platforms, access is through the Messages API and covers all models. The memory tool lets Claude save what it learns to a directory of files and retrieve it in later sessions, with your own application storing those files and executing the operations.